Hearing that Claude Code checks what its helpers bring back, a team lead named Ibrahim proposed giving every helper broad access and relying on that check to catch anything dangerous.

That plan asks too much of subagent output scanning. The scan looks at the final report of each subagent, a helper running in its own context, and only inserts backslashes or prepends a marker line where text matches certain patterns. It doesn't judge whether content is malicious, and it isn't a substitute for restricting what a subagent can reach.

It also doesn't change what an instruction in a report can do. If a report leads Claude to make a tool call, that call still goes through the session's permission checks and sandboxing. Ibrahim should limit each subagent's access and keep the session's permission checks and sandboxing in place, because those controls govern the resulting tool calls.